Everyone on a small game studio's team agrees that the launch should move to spring, and that unanimity makes the producer uneasy. Nobody has made the case for shipping on the original date. In past arguments, when people did differ, the talk went in circles because no one said what evidence would end it.

Genius Council, a plugin by Lex from SigmaStudioz in the Claude marketplace, puts a real decision to ten named problem-solving habits that act as council members. According to its listing, "one member argues the other side", so the opposing case gets a voice in the answer. The listing also says that "the disagreements come with what would settle them": where members differ, the plugin presents the split together with what would resolve it. The producer would give it the launch question and his figures, then read the opposing argument and each disagreement.